Safety classifier scores, identifiers, and usage and billing data from a Microsoft Foundry Claude deployment can live outside Azure even when inference happens on Azure infrastructure. Such operational data holds no prompts or completions, and Anthropic keeps it on its own systems. Prompts and completions are processed on Azure infrastructure, which is also where retained content sits, including content flagged by Anthropic's safety systems for Anthropic's review. The inference service is operated by Anthropic and is not inside the customer's Azure tenant. This arrangement is the Hosted on Azure option, available to Claude Desktop on 3P (third-party) with Microsoft Foundry.